During a long session that reorganizes a genealogy website's record importer, a developer notices that the agent lacks guidance on old date formats. He writes `.claude/skills/date-formats/SKILL.md`, pushes it to the mounted GitHub repository, and waits. The agent never mentions the new instructions.

This is the expected behavior of Claude Managed Agents (beta). A skill is an instruction folder that the agent uses when a task calls for it, and the search for skills in a mounted repository happens exactly once, as the session starts. A commit that lands afterward isn't picked up by the running session, whether it adds a skill or edits an existing one.

The fix is to create a new session that mounts the same `github_repository` resource. Its startup scan loads the updated skills, without any review step.